Two colleagues at an engineering firm are merging their halves of a proposal, and the lettering doesn't match. One of them asks which typeface the titles should have and which the paragraphs should have.

They had agreed to follow Ocean Depths, a maritime theme in the theme-factory skill of Anthropic's anthropics/skills repository. Its file, skills/theme-factory/themes/ocean-depths.md, settles the question under the Typography heading:

```
- **Headers**: DejaVu Sans Bold
- **Body Text**: DejaVu Sans
```

Every header in the merged proposal gets DejaVu Sans Bold, and the running text gets DejaVu Sans. Both choices come from the DejaVu Sans family, with the bold version reserved for headers. The colleagues go through both halves, apply those two fonts, and the proposal then matches the Ocean Depths typography.